**A colleague insists Agent Skills belong to Managed Agents, so our plain Messages API service would need a rewrite around `client.beta.agents`. True?**

Your service can stay as it is. On the Claude Messages API, Agent Skills (packaged instructions and files that Claude loads when relevant) are enabled through the `container` parameter alongside the code execution tool. That is a separate surface from Managed Agents, and it makes no use of `client.beta.agents`, `sessions` or `environments`. An ordinary Python call with no beta header does the job:

```python
response = client.messages.create(
    model="claude-opus-5-6", max_tokens=16000,
    container={"skills": [{"type": "anthropic", "skill_id": "xlsx", "version": "latest"}]},
    tools=[{"type": "code_execution_20260521", "name": "code_execution"}],
    messages=[{"role": "user", "content": "Build a monthly budget spreadsheet"}],
)
```

Both `container` and the code execution tool belong on each request that uses a skill.